**Our stack talks to Claude via `bedrock-runtime`, and another team uses Microsoft Foundry. Can both of us summarize old turns while keeping new ones, and does the beta get passed the same way?**

Both teams have access. Keep-tail compaction, which condenses older turns and resends recent ones verbatim, is in beta on six platforms:

- Claude API
- Amazon Bedrock
- Amazon Bedrock (bedrock-runtime)
- Claude Platform on AWS
- Claude Models on Google Cloud (Google managed)
- Microsoft Foundry

The beta is named `compact-2026-09-04`. Your platform has a specific rule: on `bedrock-runtime` the feature is available through the InvokeModel API, and you send the beta in the request body. Supported models can vary between platforms, so confirm that the model each team uses is covered where it runs.